# Tracing Values Through a Claude Tool Call: A Parcel-Tracking Case

A shipping desk gives Claude one tool, `track_parcel`, through raw HTTP calls to the Claude Messages API. Following three values from origin to destination explains how the JSON pieces link together.

**The parameter name.** `tracking_number` is declared in the tool's `input_schema`, an object schema. It is listed under `properties` with a `type` and a `description`, and naming it in `required` makes it mandatory.

```json
"input_schema": {
  "type": "object",
  "properties": {
    "tracking_number": {"type": "string", "description": "Parcel tracking number"}
  },
  "required": ["tracking_number"]
}
```

It shows up again as a key of `input` in the `tool_use` block, the block in Claude's response that prompts the caller to return a result.

**The tool name.** `track_parcel` comes back as the `name` of that block, so the desk's code knows which function to run.

**The call identifier.** The block's `id` marks this single call. The caller copies it into `tool_use_id` on a block of type `tool_result`, puts the tool's output in `content`, and sends the block in a message whose role is `user`.

All three meet in the `messages` array of the second request. It follows the layout of Anthropic's cURL weather example: the question as a plain string, then the assistant's content array with text ahead of the tool call, then a user content array with the result.

```json
"messages": [
  {"role": "user", "content": "Where is parcel ZX-4410?"},
  {"role": "assistant", "content": [
    {"type": "text", "text": "Let me look that up."},
    {"type": "tool_use", "id": "toolu_parcel7", "name": "track_parcel", "input": {"tracking_number": "ZX-4410"}}
  ]},
  {"role": "user", "content": [
    {"type": "tool_result", "tool_use_id": "toolu_parcel7", "content": "Out for delivery"}
  ]}
]
```